Samira's meal-kit widget greys out its older copies in Claude, yet Claude sometimes describes an outdated cart. The old copies look disabled but still send their contents to the model.

Her widget is an MCP App using the supersession election, which sets a `superseded` flag on older instances. That flag achieves nothing unless those instances actually stop talking to Claude. Every call to `app.updateModelContext` (data Claude can read) or `app.sendMessage` needs a guard, and the click handler that leads to such a call gets one as well. With `@modelcontextprotocol/ext-apps` in TypeScript:

```ts
function updateModelContext() {
  if (superseded) return;
  app.updateModelContext({
    content: [{ type: "text", text: `Cart has ${items.length} item(s): ${items.join(", ")}.` }],
  });
}

addButton.onclick = () => {
  if (superseded) return;
  items.push(pickRandomItem());
  render();
  updateModelContext();
};
```

`addButton` is an element in her widget's DOM, and `pickRandomItem` is her own helper that returns a string.